**What does the skeleton of a PowerPoint table look like in OOXML, and where are column widths set?**

The PowerPoint XML Reference of the pitch-deck skill in anthropics/financial-services shows a table as an `<a:tbl>` element. It opens with `<a:tblPr firstRow="1" bandRow="1">`, which holds an `<a:tableStyleId>`. Next comes `<a:tblGrid>`, where the `w` attribute of each `<a:gridCol>` sets a column width in EMUs, the unit these patterns use for sizes and positions. Row definitions follow.

```xml
<a:tbl>
  <a:tblPr firstRow="1" bandRow="1">
    <a:tableStyleId>{5C22544A-7EE6-4342-B048-85BDC9FD1C3A}</a:tableStyleId>
  </a:tblPr>
  <a:tblGrid>
    <a:gridCol w="2000000"/>
    <a:gridCol w="1200000"/>
    <a:gridCol w="1200000"/>
    <a:gridCol w="1200000"/>
  </a:tblGrid>
  <!-- Row definitions follow -->
</a:tbl>
```

The pattern is for reference and targeted edits. The reference says never to build a table from scratch in XML and to use python-pptx for that.